**Q: Do the per-chart costs Anthropic quotes for Chartography include the sandbox? I'm worried that's a big hidden chunk.**

Sandbox time is left out, but it was small. Anthropic ran Chartography, a 100-question chart-reading benchmark from Surge AI, on Claude Managed Agents with the standard cloud sandbox. For the August 2026 runs, time in that sandbox added less than 1% to the cost. A quoted figure such as $0.47 USD a chart, for Claude Opus 5 at low effort with a Claude Fable 5.1 advisor, therefore omits only a minor amount. The under-1% share was reported for those August runs specifically, so it isn't a general rate for every Managed Agents workload.